**URL mode elicitation in MCP: from community needs to implementation rules**

Before SEP-1036 (created 2025-07-22), elicitation in the Model Context Protocol (MCP) gathered non-sensitive information through in-band requests, typically a form rendered by the client. The community asked for more than that: a secure way to collect credentials without client exposure, patterns for external authorization kept separate from MCP authorization, support for payments and subscriptions, and clear security boundaries and trust models. The proposal answered with URL mode, which sends the user to a URL in the browser. It reached Final status and is kept as a historical record, and the current specification holds the authoritative requirements.

Four rules fall on the client. It must use secure browser contexts that prevent inspection of user inputs. It must validate URLs as protection against Server-Side Request Forgery (SSRF). It must get the user's explicit consent before it opens a URL. It must display the target domain clearly.

Identity is the server's responsibility. The server must verify that the user who completes a URL elicitation is the same user who initiated the request. Untrusted input from the client, such as user input, cannot serve as the basis for that check.

Developers who want to read code can use the TypeScript reference implementation that the proposal lists, which covers client and server. It lives on the `feat/url-elicitation` branch of ArcadeAI's `mcp-typescript-sdk` and can be viewed as a GitHub comparison with the modelcontextprotocol/typescript-sdk repository: https://github.com/modelcontextprotocol/typescript-sdk/compare/main...ArcadeAI:mcp-typescript-sdk:feat/url-elicitation